Two choices stay with the user before any FASTQ files are downloaded from a public study. One is confirming the genome and pipeline once a summary of the study has been presented. The other is picking a sample subset once the samples have been grouped by condition, for example treated and control. Both are marked as decision points in the GEO/SRA acquisition workflow of the nextflow-development skill in Anthropic's bio-research plugin.